Since a birdwatching trip planner in C# moved from Claude Opus 4.8 to Claude Opus 5.6, its parser meets content it never expected, and the panel that narrated each lookup needs rework.

Thinking is always on in Claude Opus 5.6. Handle thinking blocks in every response and budget for their tokens, which count toward `max_tokens` (C#: `MaxTokens`). To show thinking, or the text between tool calls, ask for summaries with `display` (C# and Go: `Display`; Ruby: `display_`). Both steps apply from Claude Opus 5, 4.8, 4.7, 4.6, 4.5, 4.1, Claude Sonnet 5.5, and Claude Sonnet 5.

A related step covers those models plus Claude Opus 5.5. An app must show progress and avoid timeouts if it streams summaries, uses LiteLLM, or has a client that waits for text. The planner falls under that step once it streams summaries to its panel.